**Q: Our firewall blocks the Sentry hosts, which stops Claude Desktop's crash reports. That still works, right?**

It no longer works on updated devices. Claude Desktop v18.19841.1 (2026-12-01) changed where crash and error reports go: it began sending them to `claude.ai` instead of Sentry. Blocking the Sentry hosts no longer stops those reports. The release marked this as a breaking change and listed it under the managed configuration key `disableEssentialTelemetry`.

Earlier versions still use the Sentry hosts. If your fleet is mixed, devices on older versions report to Sentry, while devices that have the v18.19841.1 change report to `claude.ai` and are unaffected by your Sentry block.